**Questions and answers on safeguards in Claude Code 2.1.221 and 2.1.222**

**Can a sandboxed command use a credential file without reading the real secret?**
On Linux and WSL it can, through `mode: "mask"`, added in Claude Code 2.1.221. The command reads a sentinel copy, a placeholder version of the file. The sandbox proxy puts the real value in on egress, when traffic leaves the sandbox.

**Must the whole file be masked?**
No. The sentinel can replace the entire file or just the spans that an `extract` regex captures.

**What happens on macOS?**
File masking there falls back to `deny`.

**Does auto mode check what one agent sends to another?**
From 2.1.222 it does. The permission classifier, which makes auto mode's permission decisions, evaluates a `SendMessage` message bound for another agent session before dispatch.

**Did auto mode's permission checks become cheaper?**
Version 2.1.221 reduced their prompt-cache costs by reusing the cached conversation prefix across decisions. In that release the Stats panel also started including cache tokens in its totals, shown as input, output, cache read and cache write.

**Can a workspace's git configuration alter the diffs that Claude Code displays?**
Three views stopped honoring workspace-configured diff drivers and textconv in 2.1.222: the `/diff` view, the Remote Control workspace diff, and file-edit diffs in Claude Code on the web sessions. All three are built from raw git blob content, the file data as git stores it.